**No recommended model for a refusal category**

Not every Claude API refusal category comes with a recommended model to take over the request. When a declined request falls in such a category, routing that depends on the recommendation has no destination, so the refusal reaches the caller. The developer can still retry on another model in application code if the category allows that. The configuration in which this gap appears is default routing, meaning server-side fallback with the value `"default"`.